Vaults, where Claude Managed Agents (beta) developers are otherwise advised to keep credentials, are not a safe place for a Claude API key or Claude API access token meant for the agent. The rule is that an agent receives neither of these, whether directly or through a vault. It holds in any environment, so it applies whether networking is `limited` or `unrestricted`, and it still applies when `allowed_hosts` lets the sandbox reach `api.anthropic.com`.